Since Monday, a price comparison agent for camera gear has finished its sessions without any figures from product pages. Nothing crashes. Every attempt to open a page comes back as an error, even for shops the agent has always read.

This pattern matches an organization-wide setting. On the Capabilities page of the Claude Console, an administrator can turn off web fetch, and that choice reaches `web_fetch` in Claude Managed Agents sessions (beta header `managed-agents-2026-04-01`). Once it is off, a `web_fetch` call returns an error result to the agent. The session itself does not end; it continues running.

Because the session survives, a monitor that only watches for stopped sessions misses the problem. The developer should inspect the results of the `web_fetch` calls, then ask an administrator to check the web fetch setting at `https://platform.claude.com/settings/capabilities`. Editing the agent's own domain lists does not undo the organization's switch.